**Seeing or adding a workspace's service accounts in TypeScript**

To put a service account into a workspace with the Anthropic TypeScript SDK, pass the workspace's ID first to `client.organization.workspaces.serviceAccounts.add`, which gives back a `ServiceAccountWorkspaceMember`. To see which service accounts a workspace has, pass the workspace's ID first to `client.organization.workspaces.serviceAccounts.list`, whose result type is `ServiceAccountWorkspaceMembersPageCursor`. One path serves both calls, and only the HTTP verb differs: POST adds and GET lists.

```ts
// POST /v1/organizations/workspaces/{workspace_id}/service_accounts
client.organization.workspaces.serviceAccounts.add(workspaceID, { ...params })
// GET /v1/organizations/workspaces/{workspace_id}/service_accounts
client.organization.workspaces.serviceAccounts.list(workspaceID, { ...params })
```